**Q: I was looking at a dashboard made with `/build-dashboard` from Anthropic's data plugin, and some figures showed up like $2.5M while others were written out in full. How does it decide when to shorten a number?**

That comes from `formatValue`, the formatting helper in the build-dashboard skill (knowledge-work-plugins repository). For its `'currency'` and `'number'` formats, values of 1e6 or more are abbreviated with one decimal and `M`, and values of 1e3 or more with one decimal and `K`. Smaller values print as `$` plus `toFixed(0)` for currency and with `toLocaleString()` for numbers. Currency output always starts with `$`.

```javascript
case 'currency':
    if (value >= 1e6) return `$${(value / 1e6).toFixed(1)}M`;
    if (value >= 1e3) return `$${(value / 1e3).toFixed(1)}K`;
    return `$${value.toFixed(0)}`;
```

As currency, 2500000 becomes `$2.5M`, 4200 becomes `$4.2K` and 850 becomes `$850`.